**When an MCP client gets few updates, or none**

A client might see no progress notifications at all for a request, see them at a pace the server picked, or see them without a `total` because the server does not know it. All three outcomes comply with the Model Context Protocol (MCP), version 2026-07-28, which grants each choice to the server as a MAY. They remain allowed even though the client asked for updates by putting a `progressToken` in its request metadata.